The metrics-review skill, one of the skills in Anthropic's product-management plugin, advises keeping a product dashboard to the 5-10 metrics that matter. It says that a dashboard with 50 metrics helps no one and that everything else should go into a detailed report. Under the heading of actionability, the skill adds that each metric shown should be something the team can influence. A metric the team cannot act on does not belong on the product dashboard.